**Q: Using the MCP tunnels beta from Go. Where do I get the relay token, and can I set `transport` on a tunnel?**

Version 1.77.0 of the Anthropic Go SDK (2026-09-30) covered both points for the MCP (Model Context Protocol) tunnels beta. It began returning the relay `token` in the create response. That token is one-time, so read it from the response to the call that creates the tunnel.

You cannot set `transport`. The release added a `transport` object to `Tunnel` as read-only, so your code can inspect it but not write it. MCP tunnels were in beta at that release, and both additions need anthropic-sdk-go 1.77.0 or later.